A recipe-planning app lets its agent keep notes on each household's tastes. During a restart, the developer shut the worker down cleanly. New notes survived, but an outdated note that the agent had just deleted was still there.

This is expected behavior in Claude Managed Agents (beta) with self-hosted workers. The notes live in a memory store, whose files the worker mounts as a directory on the host and syncs back. When a worker is canceled while its session has memory stores attached, it still uploads new and changed files, and it removes the store directories. It sends no deletions.

A memory that the agent deleted therefore stays in the store, unless an earlier sync had already deleted it there. After a cancellation, count on additions and edits being uploaded, and expect unsynced deletions to be missing.